**Q: I had Claude write short summaries for my doc chunks. With summary indexing, do I embed only the summary and throw the original text away?**

No. In the Claude Cookbook guide to retrieval augmented generation (RAG), published July 2, 2024, Level 2 summary indexing keeps the original text in the embedding. The Python method `SummaryIndexedVectorDB.load_data(data_file)` joins three fields of each chunk into one string, separated by blank lines: the chunk heading first, then the original text, then the Claude-generated summary. That combined string is what gets embedded.

```python
texts = [
    f"{item['chunk_heading']}\n\n{item['text']}\n\n{item['summary']}" for item in data
]
```

Each chunk therefore produces one embedding that covers heading, text and summary together. The guide's aim is more informative embeddings, potentially leading to more accurate retrieval.